Maintainer, on the Model Context Protocol (MCP) contributor ladder in SEP-2148 (created 2026-01-15), is an area steward with operational responsibility. The key privileges of the role are merge rights and release participation. Its minimum timeline is 6+ months as a Member, the ladder's role for established, active contributors. The timeline is a minimum contribution period, so actual advancement is discretionary and may take longer in practice.